Billing one customer with a different customer's token isn't possible in Claude Platform OAuth (beta), because each customer's access token is limited to billing the customer it belongs to. A token obtained through sign-in has no billing ability for anybody. That second case is the access token of a sign-in connection, the link between a person's Claude account and your app.